A Go developer building a factory quality-report summarizer needs a switch statement that decides what happens to a plant operator after Anthropic reviews it. She wants to know which field to branch on and what each value means.

The field is `programs.efs.status` on the customer's user profile, which reports the Enterprise Frontier Safeguards (EFS) decision on Claude Platform. In the Go and C# SDKs it is `Programs.Efs.Status`. It needs three branches:

- `pending`: not decided. Keep the customer's requests out of the workspace with EFS on and check later.
- `active`: approved. Continue only once the `storage` and `human_review_exemption` features are also `active`.
- `rejected`: declined or withdrawn. Treat the operator as a customer without EFS. Marking the profile again doesn't change the result.

Her `active` branch therefore contains a second check on those two features before onboarding proceeds.